**Which mode makes Claude ask before it edits my Google Calendar? Can't find it on my phone.**

The setting is **Permission mode**, and the option you want is **Manual**. The label can also read **Manually approve**. It belongs to the message box, though not every message box has it. In Claude for iOS and Claude for Android, select **+** to find it.

Set it before you ask Claude for a calendar change, and keep in mind that new conversations can start in **Auto**, where Claude can change your calendar without asking. Also check the Google Calendar connector's **Tool permissions**, because a tool set to **Always allow** can be used without asking you.